An energy analyst is comparing a building's heating use against the weather. He is less interested in single events such as hail or hurricanes than in general conditions and day-by-day recaps, in both plain and combined form.

Four tools in the Vaisala Xweather plugin, a Claude marketplace listing that provides weather intelligence for analysis and planning, are named for conditions and summaries. They come in two pairs:

```
xweather_get_weather_conditions
xweather_get_aggregated_weather_conditions
xweather_get_daily_weather_summaries
xweather_get_aggregated_daily_weather_summaries
```

The first pair is named for weather conditions and the second for daily weather summaries. Within each pair, one tool has the plain name and the other inserts `aggregated` directly after the `xweather_get_` prefix. None of the four has `current`, `forecast` or `historical` in its name. To make them available, he uses the "Add to Claude" link on the plugin's listing.